A sales director is waiting to close a deal while a thick stack of agreements sits with the paralegals, and he asks whether the wait has to last most of a week. Anthropic's case study on Wordsmith, which builds AI-powered legal technology for in-house legal teams, describes this bottleneck. A single contract review bundle could contain 400 pages across multiple agreements, and analyzing it against compliance playbooks, the lists of points a legal team checks contracts against, took paralegals three to four days. Business decisions waited in the meantime. According to the case study, Wordsmith's Claude-powered platform processes 400-page contract bundles with 300-point compliance checks in 4-5 minutes. Its headline version of the result is "4 minutes instead of 4 days."